A research engineer plans one grid of reasoning settings for three Claude models and asks whether every model accepts every setting.

They do not, according to the eval-audit-and-sweep skill's tau2-bench reference (Picking the Right Model workshop, anthropics/cwc-workshops). A cell is one combination of model, thinking and effort. `claude-haiku-4-5` rejects `adaptive` thinking and has no `effort` parameter, so it gets 2 cells. `claude-sonnet-4-6` and `claude-opus-4-7` take both and get 6 cells each: two thinking states crossed with three effort levels.

```python
CELLS = []
# Haiku: 2 cells (no effort axis; "on" uses budget_tokens, not adaptive)
for thinking_label, thinking_json in [("toff", ""), ("ton", '{"type":"enabled","budget_tokens":4096}')]:
    CELLS.append({"model": "claude-haiku-4-5", "thinking_label": thinking_label,
                  "thinking_json": thinking_json, "effort": ""})
# Sonnet and Opus: 6 cells each
for model in ["claude-sonnet-4-6", "claude-opus-4-7"]:
    for thinking_label, thinking_json in [("toff", ""), ("ton", '{"type":"adaptive"}')]:
        for effort in ["low", "medium", "high"]:
            CELLS.append({"model": model, "thinking_label": thinking_label,
                          "thinking_json": thinking_json, "effort": effort})
```

The label `toff` means thinking off, and `ton` means thinking on.